**I closed my terminal in the middle of a long Claude Code conversation. Is it gone, or can I pick it back up?**

You can get it back. To resume the most recent session, run:

```
claude --continue
```

If the one you want is older, open a list of sessions and pick from it:

```
claude --resume
```

Claude Code stores sessions locally, per project directory, so run these commands from the directory of the project you were working in. For the conversation you just lost, `claude --continue` is the shorter path, because it goes straight to the latest session without showing a list.